"Prepare Data" is the first step of the scVI integration workflow in the scvi-tools skill of Anthropic's bio-research plugin. It loads each single-cell dataset with scanpy (imported as `sc`), adds a batch annotation, and concatenates the datasets. The workflow needs raw counts, so normalized data is recovered from `.raw` before the counts are stored in a layer.

```python
adata1 = sc.read_h5ad("dataset1.h5ad")
adata2 = sc.read_h5ad("dataset2.h5ad")

adata1.obs["batch"] = "batch1"
adata2.obs["batch"] = "batch2"

adata = sc.concat([adata1, adata2], label="batch")

if hasattr(adata, 'raw') and adata.raw is not None:
    adata = adata.raw.to_adata()

adata.layers["counts"] = adata.X.copy()
```